While building a timeline viewer for a university's archived claude.ai chats, a developer labels every timestamp "started at". A reviewer then misreads an entry, believing that Claude began its reply long after the question was asked.

The label is wrong for assistant messages. In the `chat_messages` array that the Compliance API's Get chat messages endpoint returns (`GET /v1/compliance/apps/chats/{chat_id}/messages`, Claude Enterprise organizations only), the meaning of `created_at` depends on the message's `role`:

- For a `user` message, `created_at` is the moment the message was sent.
- For an `assistant` message, `created_at` is the moment Claude finished generating it.

So the viewer should check `role` and print "sent" on user entries and "finished" on assistant entries. The same meaning matters when filtering with bounds such as `created_at.lte`, because an assistant message's timestamp marks its completion and not its start.